When the Claude Tag console turns down an IP address, an Anthropic-owned host, a private-network name, or a host that cloud providers use for token exchange, it states why. A name resolving to a private address is refused by the connection check. Ports, paths, queries, and trailing slashes aren't allowed either. These are the gateway address rules for Federated agent access: a bare HTTPS host name with a domain, such as `gateway.example.com`, made of letters, numbers, hyphens, and dots, and no longer than 253 characters under current behavior, which may change.